# Pre-launch checklist for a Claude Managed Agents scheduled deployment

Run through these checks before creating a scheduled deployment, the Managed Agents beta object (header `managed-agents-2026-04-01`) that starts a session at every firing of a cron schedule.

**Resources match the environment**

- If the deployment attaches a `file` or `github_repository` resource, confirm that it targets a cloud environment, which those two types need.
- If it targets a self-hosted environment and attaches a `memory_store`, confirm that an SDK worker is in use, since one is required.
- For that same self-hosted case, plan to attach the memory store through the API or SDK. The Console's deployment form has no memory store option for self-hosted environments.

**The starting event matches the job**

- A run that exists to produce one deliverable, such as a dataset, a weekly report or a scan's findings file, opens with `user.define_outcome` and a starter rubric for the grader. Sessions use the same default.
- A later email or post doesn't change that choice. A report, dataset or PR run keeps its outcome.
- A run that files, escalates or closes tickets opens with `user.message`, because changed records in an outside system leave the grader no artifact to score.
- Conversational runs, and runs whose output can't be checked, open with `user.message` too.

**The schedule is well formed**

- It has `"type": "cron"`, an `expression` and a `timezone` given as an IANA identifier, for example `{"type": "cron", "expression": "0 20 * * 5", "timezone": "America/New_York"}`.
- The job needs nothing finer than minute-level timing, which is the maximum granularity.